**One permission row for nearly every product feature**

A role-based access control (RBAC) role in a Claude Enterprise organization can hold almost all product-feature entitlements through a single permission entry. That entry leaves out two things. Model-access entitlements are not part of it, and neither is `inference_hooks_inspection`, a product-feature entitlement that a role has only when it appears in its own row. In the output of the Claude API's List RBAC Role Permissions endpoint, available only to Claude Enterprise organizations, this blanket entry has an `organization` resource and the action `capability_access_all`.